**`generate-jwt.sh`**

`generate-jwt.sh` is the example script with which plugin-dev's MCP (Model Context Protocol) authentication reference generates JWT tokens dynamically for a Claude Code plugin. The script creates the JWT using a library or an API call, then echoes an Authorization header as JSON. The server configuration names the script in its `headersHelper` field.

```bash
#!/bin/bash
# generate-jwt.sh

# Generate JWT (using library or API call)
JWT=$(generate-jwt-token)

echo "{\"Authorization\": \"Bearer $JWT\"}"
```

```json
{
  "headersHelper": "${CLAUDE_PLUGIN_ROOT}/scripts/generate-jwt.sh"
}
```